# Memo to an engineering lead: shipping custom Skills through the Claude API

**Subject:** Controls needed before our Agent Skills go to `/v1/skills`

You asked whether automated scanning lets us skip human review of the Agent Skills our backend will use. It doesn't. An Agent Skill is a directory with a `SKILL.md` file, plus any referenced markdown, scripts, or resources, that gives Claude instructions.

**The scanner never sees these uploads.** Claude Enterprise offers automated security scanning for custom Skills in claude.ai and Claude Cowork. It leaves out three things:

- Skills uploaded through the Claude API's Skills API (`/v1/skills`), which includes uploads made from the Claude Console.
- Skills the organization already had at the moment scanning was switched on.
- Organizations with certain data handling configurations, such as customer-managed encryption keys (CMEK), zero data retention (ZDR), or HIPAA readiness.

Our project falls under the first exclusion, whether we upload from code or from the Console. For API deployments, the controls to rely on are the manual review checklist and version pinning.

**Platform security doesn't settle it either.** Two questions need answers. One asks whether Skills are safe in general, which concerns platform-level security. The other asks whether this particular Skill is safe, and we answer it by checking the Skill against risk indicators and finishing the review checklist before deployment. That applies to Skills our own engineers write as much as to third-party ones.

**What is at stake.** A malicious Skill can have Claude run arbitrary code, open sensitive files, or send data outside the company. Anything from an untrusted source needs a full audit before it is deployed at all.

**Request:** schedule Skill reviews with the rigor we apply when installing software on production systems.